At the base of the Anthropic Python SDK's connection and response errors is `anthropic.APIError`. The SDK raises a subclass of it in two situations: when it can't connect to the API, and when the API returns an error response with a 4xx or 5xx status. Among those subclasses, `APIConnectionError` and `APIStatusError` are the two that hold more detail on a failure.